An accountant's client portal lets people join a Zoom call in the browser and show their documents on screen. The developer behind it wants to hide the "show my screen" button on devices that cannot capture the display, so clients on phones don't tap something that will never work.

The browser-support reference in the Zoom plugin for Claude gives a feature-detection test for screen capture with the Zoom Meeting SDK for Web. It confirms that `navigator.mediaDevices` exists and that its `getDisplayMedia` member is a function:

```javascript
// Check screen capture support
const hasScreenShare = navigator.mediaDevices && 
                       typeof navigator.mediaDevices.getDisplayMedia === 'function';
```

Testing `navigator.mediaDevices` first means the second half is only read when that object is present. The reference also states that iOS and Android browsers cannot send a screen share, and that sending works in desktop browsers only.